**Q: I've been assuming that whenever a Claude Code self-hosted runner tries to release a session, it just succeeds. Is there a way to check?**

Release calls can be declined or fail, and two Prometheus metrics show it. Both require Claude Code v2.1.341 or later.

`claude_code_self_hosted_runner_release_calls_total{outcome}` counts the runner's calls to release a session, with `outcome` set to `released`, `declined`, or `failed`:

```promql
claude_code_self_hosted_runner_release_calls_total{outcome=~"declined|failed"}
```

`claude_code_self_hosted_runner_session_release_refused_seconds{session_id,client_platform}` applies to a session waiting at a permission prompt. Its value is the seconds elapsed since the runner's first declined or failed call to release that session. Self-hosted environments are in public beta on Team and Enterprise plans.